A developer at a travel company runs two calls back to back in Python. The first asks the agent to find new rail routes in Spain, and the second says, "Which of those run overnight?" The second call has nothing to connect "those" to, and she suspects a bug.

Nothing is broken. She is using the `query()` function of the Claude Agent SDK, which creates a stateless, single-turn agent interaction. Stateless means that each call is independent: it has no conversation memory and receives no context from previous queries. The agent may search several times within one call, but none of that carries over to the next.

She has two ways forward. She can write each `query()` prompt so that it stands alone, naming the routes or the topic in full. If the follow-up must build on earlier findings, she can switch to `ClaudeSDKClient`, which maintains conversation history across queries.